A quiet stretch after a dynamic workflow run is announced does not show that anything has failed. In Claude Managed Agents (beta), execution can begin some time after `workflow_run.created`, and the client hears of it through `workflow_run.status_running`. The same event returns every time the run continues from a session budget pause, so repeats for one `workflow_run_id` are expected. A client should avoid blocking on it after an interrupt, because a run resuming from an interrupt might continue without sending it.